In the Anthropic Python SDK, `inference_geo` is a top-level argument of `client.messages.create`, placed beside `model`, `max_tokens` and `messages`. It selects where model inference runs for that Claude Messages API request, and the value `"us"` limits inference to US-based infrastructure. The parameter works on Claude 4.6 and later models, such as `claude-opus-5-6` in this call:

```python
client = anthropic.Anthropic()

response = client.messages.create(
    model="claude-opus-5-6",
    max_tokens=1024,
    inference_geo="us",
    messages=[
        {"role": "user", "content": "Summarize the key points of this document."}
    ],
)
```